**Q: I use Python with Anthropic's Files and Skills APIs. Did Anthropic show what the code change looks like now that they're stable?**

It did. Anthropic's changelog illustrated the move out of beta with a Python diff, a before-and-after comparison of code, that moved Files API and Skills API calls off `client.beta`. The edit to look for in a Python codebase is any Files or Skills call that still goes through `client.beta`.

At the level of the requests themselves, Anthropic stated that calls to `/v1/files` and `/v1/skills` no longer need beta headers, though requests that still send them keep working. Both APIs are now stable.